**Worked example: exploring the Linear GraphQL schema before reading notifications**

Schema introspection means asking a GraphQL API to describe its own types and fields. The Linear reference in the `linear-api` skill of Anthropic's claude-tag-plugins repository gives two introspection queries. This example applies them to the task of reading a user's Linear inbox.

The first step is to see what the API offers at its root. One query covers both reads and writes:

```graphql
{ __schema { queryType { fields { name description } } mutationType { fields { name } } } }
```

As written, it asks for the name and description of each root query field and only the name of each mutation. The root field that matters for the inbox is `notifications(filter, first)`, which returns the authenticated user's notifications.

The second step is to look inside a type. The reference demonstrates this with `Issue`:

```graphql
{ __type(name: "Issue") { fields { name type { name kind ofType { name } } } } }
```

The pattern works for any type, so only the name has to change in order to inspect an issue notification:

```graphql
{ __type(name: "IssueNotification") { fields { name type { name kind ofType { name } } } } }
```

For `IssueNotification`, the skill's reference names the fields `type`, `readAt`, `snoozedUntilAt`, `issue`, `comment` and `actor`. The introspection result reports each field's name together with its type's `name`, `kind` and `ofType`. Running the `Issue` version is the way to discover which fields that type has.